"Make an explainer where the creator says these three lines," writes a marketer at a meal-kit company, pasting in his own script. He doesn't want to be quizzed about whether the clip needs a voice.

Under the QuickDesign CLI skill (the `quickdesign` skill in the anthropics/claude-plugins-community repository), he won't be. The skill asks Claude to check whether a video should be spoken or silent only when the request is ambiguous. Phrases such as "talking-avatar", "creator says", "voiceover", "explainer" and "ad with script", or a script supplied by the user, count as strong signals for a spoken video. Claude builds the script, places it in the plan summary that precedes any video generation, and generates with `generate_audio: true` and the speech quoted inline in the prompt. The spoken-or-silent question is skipped, though the plan summary still appears before generation.